The scratchpad in Claude Code is a per-session directory that Claude uses for temporary files. Intermediate results, helper scripts and drafts that don't belong in your project go there. Claude writes to the scratchpad instead of `/tmp`, and it can create, edit and read files inside it without a permission prompt. When Claude says it saved something "to the scratchpad", the file is in this directory.